For a podcast app that turns episode titles into short blurbs, the developer wants Claude to skip any preliminary reasoning. She never asked for reasoning in her requests, so she assumes none takes place.

That assumption doesn't hold in the Claude Messages API. Thinking, the step in which Claude works through a problem before it answers, is on by default there. Leaving the `thinking` parameter out is therefore not a way to switch it off. The explicit switch is:

```text
thinking: {"type": "disabled"}
```

This value has a condition: it turns thinking off only on models that accept it, so she needs to confirm that her chosen model does before relying on it. The default isn't universal either. Where thinking is off by default, setting the `thinking` parameter is what turns it on.